**"Yes, apart from the refund questions." Does that count as sign-off on my Claude eval's test cases?**

Not yet. Any qualified reply of the "mostly, but..." kind means that the input set for your Claude-powered app is still unapproved. Two things have to happen. First, fix the objection itself: find out what is wrong with the refund questions and change the set accordingly. Second, show the revised set to the app's owner again. Making the fix on your own and assuming that it satisfies them leaves out the second half. Work on the eval continues once the owner has looked at the revised inputs and answered yes.